**Inline PDF or uploaded file: is retention different on the Claude API?**

*Hi! I can either put a PDF straight into my message or upload it first. Apart from convenience, is there a data difference?*

There is. PDF support in `/v1/messages` is eligible for zero data retention (Legacy ZDR and the beta Enterprise Frontier Safeguards ZDR) and for HIPAA readiness. The HIPAA eligibility, however, covers only PDFs sent inline through the Messages API.

Uploading uses the Files API (`/v1/files`), which is eligible for neither ZDR nor HIPAA readiness. An uploaded file stays until you explicitly delete it or its configured expiration arrives. Don't count on the API to block uploads under either arrangement, and with HIPAA readiness enabled, keep protected health information (PHI) out of the Files API.